**Model roster for the effort parameter (Claude API)**

Effort, the Claude Platform setting that trades response thoroughness against token efficiency, has the status Available on the Claude API for 19 models, and the Messages API and Managed Agents share one roster. By family, it covers Claude Haiku 5.5; Claude Sonnet 4.6, 5, 5.5 and 5.6; Claude Opus 4.5, 4.6, 4.7, 4.8, 5, 5.5 and 5.6; Claude Fable 5, 5.1 and 5.2; and Claude Mythos Preview with Mythos 5, 5.1 and 5.2. Other platforms, such as Amazon Bedrock, have model lists of their own.